**Q: I sign in to AWS as an IAM role. Since `execution_identity` is optional, can I skip it and trust that my Managed Agents session picks a predictable role?**

You can't rely on that, so name the role. When a caller signed in as an IAM role creates a Claude Managed Agents session on Amazon Bedrock (`POST /anthropic/v1/sessions`, beta API) and leaves out both `execution_identity` and its older name `role_arn`, three outcomes are possible. Amazon Bedrock can add a role, the session can take the agent's `execution_identity`, or the request can fail with a 400 error.

To be sure which IAM role the session runs as, set it explicitly and do not send the top-level `role_arn` as well:

```json
{
  "agent": "<agent ID>",
  "environment_id": "<sandbox ARN>",
  "execution_identity": {"type": "aws_role", "role_arn": "<role ARN>"}
}
```